**PHP + Claude on Bedrock. Composer line?**

For Amazon Bedrock's `bedrock-runtime` endpoint, require the Anthropic PHP SDK together with the AWS SDK for PHP:

```bash
composer require "anthropic-ai/sdk:<1.0" aws/aws-sdk-php
```

Keep the `<1.0` constraint. It holds `anthropic-ai/sdk` on the last major version before API version `2026-10-21`. The latest SDK version sends `2026-10-21` by default, including through Bedrock, and Claude models numbered 4.6 or lower don't support that API version there. Requests that send it to those models can return a 400 error.

If your app already calls one of those models with a working SDK version, stay on it and pin it so that a later install doesn't upgrade it.